A contractor is writing a web client for a hardware store's shopping agent and needs to know which messages arrive from the server and what to do with one she does not recognize.

For agents built on anthropics/commerce-agents, the event list is the docstring of `commerce_common/streaming.py`. The function `to_sse` frames each event, and a host ignores types it does not know, so her client should skip unfamiliar ones. Four events carry display data:

- `ui` carries one enriched component, meaning a card whose facts the server has joined in.
- `ui_partial` carries the same component while its call is still streaming.
- `cart_update` carries the whole cart after a cart write.
- `change_update` carries a change record after it moved.

Because `cart_update` holds the whole cart, she can redraw her cart view directly from it.